Reversibility and potential impact are the two tests in Anthropic's sample prompt for balancing autonomy and safety on Claude Opus 4.6. The prompt opens by asking the model to consider both, then sorts actions into two groups:

```text
You are encouraged to
take local, reversible actions like editing files or running tests, but for actions that
are hard to reverse, affect shared systems, or could be destructive, ask the user before
proceeding.
```

The first group is encouraged. The second group waits for the user's answer.